Jason Clinton, Deputy CISO at Anthropic, is quoted in "The enterprise guide to securing coding agents" (November 23, 2026) on the role of a chief information security officer. He said: "A CISO's responsibility in the age of agentic AI is not to achieve zero risk. Instead, our jobs are to make agentic risk legible and bounded. This way, we can deliberately accept what we can manage, so the business moves on our terms instead of around us."